# Worked example: one Claude Code advisor, several models in the session

Claude Code's deprecated advisor feature lets Claude consult a second model, which must rank at or above the model that calls it. The capability order for main models, lowest first, is Haiku 4.5; Sonnet 4.6; Opus 4.6; Sonnet 5 or Haiku 5.5; Opus 4.7 or Opus 4.8; Sonnet 5.5; Sonnet 5.6; Opus 5 or later; Fable 5; Fable 5.1; Fable 5.2.

**Setup.** The main model is Opus 5.5, one subagent runs on Haiku 5.5, and Claude Code is v2.1.293 or later, which Haiku 5.5 requires:

```bash
claude --advisor claude-haiku-5-5
```

**Does the session start?** It does. Haiku 5.5 can act as an advisor and merely ranks too low, so the launch succeeds whether or not the session is a background one.

**Does the main model get advice?** No. Opus 5 or later accepts only Fable or Opus 5 or later, so Opus 5.5 runs without the advisor.

**What about the subagent?** Subagents inherit the configured advisor and check the pairing against their own model. Haiku 5.5 accepts Haiku 5.5, so this subagent may still use it.

**Variation: Opus 4.8 as the advisor.** An Opus 4.7 or Opus 4.8 main model accepts it, along with Fable, any Opus from 4.7 on, and Sonnet 5.5 or later (Sonnet 5.5 needs v2.1.287 or later in this pairing). A Sonnet 5.5 main model doesn't accept Opus 4.8, since its list is Fable, Opus 5 or later, and Sonnet 5.5 or later. Sonnet 5.6 is narrower still, with Fable, Opus 5 or later, and Sonnet 5.6.